**The `Setting sources` line in `/status`**

`Setting sources` is a line in the output of `/status`, a command that runs inside a Claude Code session. When server-managed settings apply, this line lists `Enterprise managed settings` with `remote` in parentheses. Server-managed settings are the configuration that an Owner of a Claude for Teams or Claude for Enterprise organization defines on claude.ai and that Claude Code fetches from Anthropic's servers, so the entry lets a user confirm their delivery from within the session.